Claude Fable, a Claude model, was used at Montgomery County Food Bank to begin matching records across separate donor, email and volunteer platforms, according to the food bank's Claude customer case study. Marketing and Communications Manager Jay Martin and Data Analytics Manager Stephanie Arend turned to it after third-party import tools failed to close the gaps, and email bounces fell. The team keeps donor records, which hold personal information, out of Claude.